Oluwaseun maintains an internal admin dashboard. He is adding a panel that shows one colleague's invitation and needs a name for the data type his code will hold, so that the next maintainer can match it to Anthropic's terminology.

The panel calls Get Invite, the Claude API endpoint `GET /v1/organizations/invites/{invite_id}` in the beta organization API. What it returns is a `BetaOrganizationInvite` object, which represents the one invite whose ID was given in the path. Oluwaseun can label his data structure with that name. The example 200 response for a `BetaOrganizationInvite` shows what such an object looks like in JSON, with entries such as `"type": "invite"`, `"status": "pending"` and `"email": "user@example.com"`.